Owen manages a platform team and wants every engineer to see which files changed after Claude Code runs a shell command in their Git repository. He commits `"bashEditDiffEnabled": true` to `.claude/settings.json`, and nothing changes for anyone.

For this setting, which requires Claude Code v2.1.269 or later, a `true` counts only when it comes from user settings, JSON passed with `--settings`, or managed settings. Neither repository file, `.claude/settings.json` nor `.claude/settings.local.json`, can turn the recording on. Owen can ask engineers to add the key to `~/.claude/settings.json` or have the organization deploy it through managed settings:

```json
{
  "bashEditDiffEnabled": true
}
```

The rule is asymmetric. A `false` in either repository file does turn recording off, unless a higher-precedence settings file sets `true`.